**So, funny story: we borrowed another team's Claude Enterprise MCP tunnel ID by accident and have since fixed it. I'd like to wipe every token and CA on their tunnel's page that looks like ours. Any reason not to?**

Yes: their installs may depend on some of them. Keep each token or certificate authority (CA) that an install on that tunnel, the wrong tunnel, still uses. Revoking a CA makes requests fail at once on any install using it, until an Owner adds it back or it is replaced.

A second rule covers location. During this cleanup, the wrong tunnel is the only place to revoke a CA, so leave the correct tunnel's CAs alone. These instructions cover research preview tunnels only on release 3.0.0 or later.